SEP-2567 (created 2026-03-11) removes the Model Context Protocol (MCP) session, so servers that tag traces, logs or rate-limit buckets with the session ID need another scoping mechanism. The typical replacements are the authenticated principal (the bearer token subject or API key) or a request-level correlation ID. The proposal notes that session-ID correlation was already inconsistent: clients that opened a session per tool call put every event in its own bucket, and clients that didn't resume sessions broke the correlation at every restart.